A Model Context Protocol (MCP) server deciding how to report a bad tool argument has a single answer under SEP-1303 (2025-08-05): all argument validation failures go out as Tool Execution Errors, in the tool result. Protocol Errors, the JSON-RPC-level mechanism, lose their "invalid argument" category. What used to be split between `invalid argument` and `invalid input data` now sits under one heading, `input validation errors`. Protocol changes made after the proposal became Final are not reflected in it.